**How a QuickDesign prompt points to a specific reference photo**

When several photos are attached to one QuickDesign job, the prompt needs a way to say which photo it means. Order on the command line settles this, according to the QuickDesign skill in anthropics/claude-plugins-community. Both nano-banana-2 and Seedance 2.0 R2V (reference-to-video) reason over the references in the order in which they were submitted, and each receives a numbered tag that the prompt cites in place of a description. Whichever `--reference-image` comes first is `@Image1`, followed by `@Image2`, then `@Image3`.

```bash
--prompt "@Image1 holds a sneaker matching @Image2 exactly (replicate the stitching pattern visible in @Image3)..."
```